**Trust Center News Feed**

The Trust Center News Feed is Anthropic's subscription channel for proactive updates about where Anthropic or its Subprocessors operate. Customers of commercial products such as Claude Enterprise and the Anthropic API can subscribe to it. Anthropic uses multiple cloud service providers to process customer data and documents them in its Subprocessor list, and the News Feed delivers location updates to subscribers proactively.